**How to make team conversation usable by agents, following Slack's practice**

Jaime DeLanghe, Slack's Chief Product Officer, says research papers from Slack's early days showed that conversation did not become knowledge: it "just hangs out there and people still have to repeat themselves." Anthropic's article on Slack's human-agent teams says that sorting through this material was beyond human ability and now falls to agents. It recommends these steps.

1. **Default to public channels.** Agents can learn only from what they can see. A decision made in a direct message (DM) or private thread is invisible to them and stays lost to the organization. Slack has advised public-by-default channels since its earliest days.
2. **Go private on purpose.** DeLanghe suggests leaving a channel public unless there is a specific reason to gate context and knowledge. Non-sensitive projects, announcements and Q&A channels belong in the open. A private channel is a blind spot for every agent that reports on it.
3. **Let psychological safety set the line.** After genuinely sensitive material has been walled off, work mostly retreats into DMs because people are uncomfortable being seen mid-process, not because of secrecy. People should feel confident posting rough drafts and half-formed questions. In DeLanghe's words, "you gain trust by giving trust."
4. **Ask for reasoning as well as the record.** Have an agent reconstruct why something was decided and how the context has shifted since, instead of searching only for what was decided.
5. **Connect more context.** The more meetings, emails, calendars and document repositories you connect, the less your team repeats itself.

Open history also helps new hires, who onboard into past discussion instead of an empty inbox.